Upgrading the SDK is one way to stop writing resume code for Claude API turns that pause when server-side tools, such as web search, reach the server loop's iteration limit. Python needs `anthropic` 1.1.0 or later, and TypeScript needs `@anthropic-ai/sdk` 0.121.0 or later. In those releases, the beta tool runner continues a `pause_turn` response on its own, with each continuation counted against `max_iterations`.